**Q: We want to point an existing `anthropic_federation_rule` at a different identity issuer. I assume I edit `issuer_id` and Terraform updates the rule in place?**

No. In the Anthropic Terraform provider (public beta), `issuer_id` holds the tagged ID of the federation issuer, a value like `fdis_01SDCCSbTxrXDpWc1phhtcfK`, and it cannot be updated in place. Changing it replaces the resource: Terraform destroys the rule and re-creates it.

Replacement also runs into the rule's `deletion_protection` argument, which defaults to `true` and makes Terraform refuse to destroy or replace the rule. To move to another issuer, set `deletion_protection` to `false`, apply that change first, and then change `issuer_id`. Replacing the rule archives the old one.